**`effective_bucket`**

`effective_bucket` identifies the Cloud Storage bucket that a region applies right now for Claude on Google Cloud's Agent Platform. It has two fields, `bucket_name` and `project_number`, and it is `null` when the region applies no bucket. All five storage region statuses returned by the Claude API's beta Get Google-Managed Project Data Controls endpoint include it. While a replacement bucket is `pending` or `failed`, the field shows the previous bucket.